A museum's collections-cataloging assistant is being shut down. The developer asked Anthropic to drop its record of the Amazon S3 bucket, received an "in use" error, and can't tell whether to retry or to fix something.

One field settles it. For customer-owned storage under Enterprise Frontier Safeguards (EFS, in beta on Claude Platform), the first Admin API delete of a `draining` bucket's External Storage (Anthropic's record of the bucket) returns a 400 error with `external_storage_in_use`. The next step is to get the External Storage and look at `status.removal_started`.

When the value is `false`, the message in the error explains what to do. When it is `true`, removal has begun and can't be undone, and the developer resends the delete every few minutes until it succeeds. The bucket and Anthropic's access to it stay in place until then.